A `try`/`except` block on `anthropic.BadRequestError` gives Python code a graceful way to handle Agent Skill errors from the Claude Messages API. The handler looks for the word `skill` in the error text and re-raises anything else.

```python
client = anthropic.Anthropic()

try:
    response = client.messages.create(
        model="claude-opus-5-6",
        max_tokens=4096,
        container={
            "skills": [
                {
                    "type": "custom",
                    "skill_id": "skill_01AbCdEfGhIjKlMnOpQrStUv",
                    "version": "latest",
                }
            ]
        },
        messages=[{"role": "user", "content": "Process data"}],
        tools=[{"type": "code_execution_20250825", "name": "code_execution"}],
    )
except anthropic.BadRequestError as e:
    if "skill" in str(e):
        print(f"Skill error: {e}")
    else:
        raise
```

Skill-specific handling goes in the `if` branch, beside the `print` call.